**When `/effort` lasts one session**

`/effort`, the Claude Code command that changes how much a model reasons, applies to the current session only in three contexts: a session attached to a remote worker, a `-p` run, and the Agent SDK. Certain picks made in interactive sessions are also limited to that session. The message that `/effort` prints states whether the level was saved or applied to the session alone.